A timeout, a DNS failure or a TLS failure can end a probe step before the MCP server returns any HTTP error, leaving nothing to capture. When the server does answer the failing step with an error response, the Claude API passes that response back to the caller. In the result of the beta `mcp_oauth_validate` endpoint for MCP OAuth credentials in Managed Agents vaults, both outcomes show in `mcp_probe.http_response`, which holds the error response when one exists and `null` otherwise.